**All the agents in my Claude Managed Agents session share one filesystem, so a short handoff like "review the changes" should be enough, shouldn't it?**

The filesystem is shared, but the conversation is not. In a multiagent session (beta), a subagent sees none of the coordinator's conversation, so it doesn't know which changes you mean, what must stay true, or what shape of answer you want. Each task has to carry three things: the paths, the constraints and the report format.

A workable handoff reads more like: "Review `src/queue.py` and `src/worker.py`. A job must never be processed twice. Report each finding as file:line with a suggested fix." Since the coordinator writes these tasks, tell it in its `system` prompt to include all three, with both input and output paths where files are produced.